**`BetaRefusalStopDetails::category` in the Anthropic Java SDK**

`BetaRefusalStopDetails::category` gives the category of a refusal on a beta message. Since Anthropic Java SDK 3.27.0 (2026-12-22), it is reached in steps, because `stopDetails()` on beta messages returns the `BetaStopDetails` union. `BetaStopDetails::refusal` selects the refusal from that union, and the category is then read from the refusal:

```java
message.stopDetails().flatMap(BetaStopDetails::refusal).flatMap(BetaRefusalStopDetails::category)
```

Here `message` is a beta message.